**Protecting what the first apply built**

Never apply a plan that replaces a tainted grant on a customer-owned Google Cloud Storage bucket in Enterprise Frontier Safeguards (beta). A grant present in Google Cloud gets `terraform untaint` with its address, while a missing one gets `terraform state rm` with its address and a new apply. Terraform words this as "is tainted, so must be replaced." Separately, pass the first apply's values when you see "Instance cannot be destroyed." or "organization_id differs from the value that Terraform's state keeps". A wrong first `organization_id` goes to your Anthropic account team, with nothing changed.